**Both "pending" errors in the Plugins API just mean "try again later," don't they?**

They describe different unfinished work, so handle them separately. These are the two codes in the Claude Enterprise Plugins API:

- `scan_pending` comes with status 409. The version's `content_scan` still reads `processing`. Wait until the scan finishes, then retry the request.
- `registration_pending` comes with status 503. The files have already been stored, but the plugin's skills could not yet be made available to members.

The second one calls for more care. Because the files are saved, it is not a case where nothing happened, and an upload should not be resent as if it had been lost. The Plugins API troubleshooting guide covers what to do next.